Streaming over SSE (server-sent events) is how the Anthropic Go SDK's client for Amazon Bedrock's `bedrock-mantle` endpoint delivers streamed responses from Claude. A Go application pointed at that endpoint imports the package below and calls `bedrock.NewMantleClient`. The choice of function follows the endpoint, so this one applies to `bedrock-mantle` and not to `bedrock-runtime`.

```go
import "github.com/anthropics/anthropic-sdk-go/v2/bedrock"
```